**Post-migration checks for Claude Enterprise seats**

The post-migration checks cover four items once Standard and Premium seats have become Claude Enterprise seats. In Organization settings → Billing, admins confirm that the number of Claude Enterprise seats matches expectations. In Organization settings → Members, they spot-check that users are assigned the Claude Enterprise seat. In Organization settings → Usage, they verify org-level and individual spend caps. Orgs using SCIM provisioning with group mappings enabled also confirm that group assignments reference the new seat type.